On a public library's research kiosk, easy questions work and hard ones end in "No response." The developer's JavaScript starts a countdown when the request goes out and restarts it only when new words arrive for the screen.

Claude can think for longer than that countdown before any words come. Meanwhile the Claude API keeps the stream open with events that carry no text, such as `thinking_delta` events whose `thinking` string is empty. The kiosk receives them and ignores them. Moving the reset so that every event counts fixes the false timeout:

```javascript
function onEvent(event) {
  clearTimeout(timer);
  timer = setTimeout(giveUp, IDLE_MS);
  handle(event);
}
```

Raising the timeout is the other option. The same advice applies to a proxy between the kiosk and the API that times out while it waits for text.